**Moving sideways through a wide spreadsheet**

Horizontal movement is available as well as vertical: Claude can request `"left"` or `"right"` in addition to `"up"` and `"down"` through `scroll_direction`. How far to go is `scroll_amount`, a number of wheel clicks. Claude may target a point with `coordinate` or omit it to act under the cursor, and may hold modifier keys through `text`. An input for moving right five clicks is `{"scroll_direction": "right", "scroll_amount": 5}`. All of these belong to the `scroll` member of `computer_toolset_20260801`, the Claude API computer use toolset.